Three kinds of manipulation are ruled out or exposed for an organization's Access Transparency events on Claude Platform. Deleting or rewriting a committed event makes verification fail against a checkpoint (a signed commitment to the log's contents) that the customer holds. Serving a different history from the previous one produces a failure too. Adding an event inside already verified history is impossible, as entries go only at the end. These properties belong to the transparency log, currently in beta.